The `tool_choice` setting on the Claude API affects the size of the tool use system prompt, the prompt added automatically when a request provides tools. One token count covers `auto` or `none`, and another covers `any` or `tool`. For every model with both counts listed, the `any`/`tool` figure is higher. Claude Opus 5, for example, uses 286 tokens in the first case and 406 in the second.